**Glossary: terms around credential state in Claude Tag**

These entries cover the Claude Tag API (beta, Claude Enterprise organizations only).

**Bundle credential.** A secret and its settings, stored in a Bundle. One that you add applies to Claude's requests that match its hosts and path prefixes. Its ID starts with `apc_`.

**`read_only`.** A Boolean on every credential in a response (`readOnly` in Java and PHP, `ReadOnly` in C# and Go). It answers one question: can this API change the credential? It makes no statement about Claude's actions, so `true` is no guarantee that Claude only reads data with the secret.

**Waiting for approval, or not enabled.** Two states in which Claude can't use a credential. In either state the API reports the credential as read-only. Having one of the four types that the API can add (`bearer`, `basic`, `gcp_service_account_key`, `oauth2_jwt_bearer`) doesn't exempt it.

**Rotation.** Replacing the stored secret by sending a new one in `auth` with `POST /credentials/{credential_id}`. Rotation through the API depends on the credential being editable at that moment. A credential created through the API can turn read-only after a change in claude.ai, and from then on the update returns `400` with `credential_read_only`.

**Null `path_prefixes`.** What the API returns for every read-only credential, whatever paths it really matches. The real paths are visible in claude.ai. Each SDK spells the field and the value its own way:

| Language | Field | Value |
| --- | --- | --- |
| Python, Rust | `path_prefixes` | `None` |
| Ruby | `path_prefixes` | `nil` |
| Go | `PathPrefixes` | `nil` |
| Java | `pathPrefixes` | `Optional.empty()` |
| PHP | `pathPrefixes` | `null` |
| C# | `PathPrefixes` | `null` |